Each Monday, a revenue analyst at a company on Claude Enterprise pastes warehouse numbers into charts. Each Tuesday, executives ask where a figure came from and how old it is. She wants reports that answer those questions themselves.

The Data template for Claude artifacts fits. It is one of the starting points for creating an artifact, and it builds dashboards, data stories, narrated short videos, and letters from a data warehouse or connected apps. Every chart shows its query and when it was last refreshed.

Availability depends on the plan. Data is on by default on Team plans. On Enterprise plans, it turns on by default on November 20, 2026, and it can be enabled sooner. To start before that date, she asks an Owner to open Organization settings > Artifacts and turn on Data under Templates.